**Q: I assumed only an Owner could change how long Claude Tag keeps inactive Slack sessions. Is that right?**

No, an Owner isn't the only one. The **Retention period for Claude Tag sessions** setting, available on the Enterprise plan, can be set by an Owner or by any member whose custom role sets **Privacy** to **Can manage**. Either of them can start, change, or stop the period after which inactive Claude Tag sessions are deleted.

A member whose role sets **Privacy** to **Can view** can see the saved period but can't change it. If you want a colleague who isn't an Owner to handle this setting, give their custom role **Can manage** for **Privacy**. Custom roles are at https://claude.ai/admin-settings/roles.